Kofi writes developer training material and wants the code samples on a published page set in JetBrains Mono. He also worries that the page will break for a trainee if a font fails to load.

He's building a Claude Code artifact, a live web page published from his session to claude.ai (Pro, Max, Ultra, Team, and Enterprise plans). To get a specific typeface, he names it in his prompt or in his project's design system, for example with this line in CLAUDE.md:

```markdown
- Typography: Inter for body, JetBrains Mono for code
```

Claude handles fonts in two ways. It can load a typeface from Google Fonts, and it inlines any other typeface as a `@font-face` data URI. Every typeface also gets a fallback stack, so the page still renders for the trainee when a font doesn't load.